**How the Millentic connector answers questions**

The Millentic connector lets a user put questions to Claude in plain language and receive answers drawn from live business data. The Millentic listing in the Claude marketplace describes four steps: Claude finds the right tables, builds the query, checks it, and shows the result. That result takes the form of a table, a pivot or a chart, and it is displayed directly in the conversation.